**What connecting a Slack workspace does in Claude Tag**

Connecting a Slack workspace is an action that an organization owner takes in claude.ai, and it has two effects in Claude Tag. First, the organization owns the workspace and its channels for as long as the connection is active. Second, the workspace is set up, so Claude Tag holds a settings record for it. Connecting a Slack Enterprise Grid sets up as many as 200 of the Grid's workspaces shortly afterward. These rules apply to the Claude Tag API, which is in beta for Claude Enterprise organizations only.